**My troubleshooting script calls `find-message` from the admin CLI we've had for a while. It stopped working once our self-hosted Claude Managed Agents server went to 0.20.0. What's the replacement?**

Switch to the `cma-server-admin` tool that ships in the new release's archive, the `.tar.gz` file you extracted for the upgrade. The `find-message` command in the old admin CLI fails against 0.20.0, so the copy your script points to is the problem. This is among the operations that work on 0.18.0 and break on 0.20.0. Change the script so that it runs `cma-server-admin` from the 0.20.0 archive, and check any other automation that still calls the older CLI for this command.